An auction house drafts lot descriptions through single Claude Messages API calls and researches provenance with Claude Managed Agents. Its developer wants one spending dial for both and worries that the two products support it on different models.

The dial is effort, the parameter that governs how many tokens Claude spends on a response. On the Claude API, both products list it as Available for an identical set of 19 models:

- Claude Opus 4.5, 4.6, 4.7, 4.8, 5, 5.5 and 5.6
- Claude Sonnet 4.6, 5, 5.5 and 5.6
- Claude Haiku 5.5
- Claude Fable 5, 5.1 and 5.2
- Claude Mythos Preview, and Claude Mythos 5, 5.1 and 5.2

Send `output_config.effort` in the Messages API. In Managed Agents, set `effort` on the agent's model object or a session's model override. Cloud platforms such as Amazon Bedrock have their own model lists.